The subnet reserved for a brewery's batch-tracking agent blocks every outbound connection until someone opens it. The developer wants to know which openings the basics require, before any optional integration is added.

On self-hosted Claude Managed Agents, the server connects only to a defined set of destinations, and four of them form the core:

- The inference provider, meaning the service that answers model calls, which is the Claude API by default.
- The server's database.
- The services that issue the server's credential for model calls, only if it gets that credential from a service.
- A cloud provider's service for listing models, only if the inference provider lists its models on a separate service.

Further destinations, such as allowed MCP servers or Git hosts, depend on what the brewery allows or configures. The set describes the server alone, not the workers that run the agent's tools.